To keep transport coordinators informed, a school-bus routing agent on Claude Sonnet 5.5 attaches a request for a status note behind nearly every batch of tool output, with no upper limit. The developer assumes that more prompting can't hurt.

It can. Claude Sonnet 5.5 may take frequent text placed after tool results for a prompt injection, meaning planted instructions that don't come from the developer or the user. Anthropic's guidance for the Claude API is to cap the nudges: when a turn stays quiet, stop after two or three.

The nudge itself belongs in a turn-scoped system message (`"role": "system"` with `"clear_at": "next_user_message"`, beta `mid-conversation-system-clear-at-2026-08-21`), which lasts until the next user message. Anthropic's Python example waits for five silent steps before sending one, allows it only while `reminders < MAX_REMINDERS` with `MAX_REMINDERS = 3`, and resets the count once Claude says something.